Preparing for a Zoom SDK upgrade starts with the changelog entry for the version being adopted. From it, the developer records what breaks and what is deprecated, tries the change in a development environment, and works out a migration plan for APIs that are being deprecated. Those four preparation steps, in that order, come from the SDK Upgrade Guide, a reference file in the partner-built Zoom plugin for Claude that covers the Meeting SDK and Video SDK and sits in the knowledge-work-plugins GitHub repository.